Stage, credits and team are the three factors that one Claude marketplace plugin weighs when it proposes an architecture for a startup. The plugin's listing on claude.com says that it picks the smallest architecture that fits those factors. Scaffolding comes as a possible second step: once the recommendation exists, the plugin can create the initial structure for it. The plugin making these recommendations is AWS Startup Advisor.